Polling for new events with a repeated shell command is how a developer of a museum gift-shop product describer currently follows his agent. The console on a self-hosted Claude Managed Agents server replaces that habit with a browser page. After he selects **Sessions** in the sidebar and opens a session, the page updates while the agent works, and he can send the agent a message from the same place. Creating agents and starting sessions is possible in the console too.

Getting in requires single sign-on. On the Docker Compose development stack, he can try it with the release's mock sign-in provider and open `http://127.0.0.1:8400/` in a browser on the same machine. That provider gives an administrator's token to anyone who reaches it, so he uses it with throwaway data only.